**The Claude Opus 5.6 migration guide and its request rules**

The migration guide for Claude Opus 5.6 helps developers move code from an earlier Claude model to `claude-opus-5-6`. Inside it, a section titled "Request requirements" deals with one specific problem: settings that can cause a request to return a 400 error. Forced tool use, prefill, and sampling parameters are among the settings it covers. A developer porting an existing integration can read that section and compare it with what their requests send today.